The supplier-quote-request skill of Claude for Manufacturing lists what follows a recorded sourcing decision. Claude is told to say that no purchase order has been raised and nothing has gone to any supplier, to set the status to `decided` in the `## Sourcing events` block on the Open work page, and to save the selection record there as `sourcing/<event-id>/decision.txt`. Award and regret notes are drafts on request, one per supplier, each passing through the outbound check. A regret note never carries the winning price or name.